**Q:** I'm adding a dry-run stage to the pipeline that pushes our Claude Tag Slack settings from Git. Which changes deserve a loud flag?

**A:** Flag three kinds, because a sync through the Claude Tag API (beta, Claude Enterprise organizations only) can end running sessions or let Claude answer where it didn't before:

- **Any guest policy change.** The guest policy sets what Claude does while a Slack guest is present, and changing it can end Claude's running sessions.
- **A stored `false` being cleared.** Clearing means setting a value to `null` so that it's inherited again, and this can turn Claude on.
- **A guest policy of `restrict` being cleared.** Claude can then answer while a Slack guest is in the channel.

Since a sync clears the settings that your configuration doesn't declare, check omissions as well as edits.